BlackLine states in its Claude Marketplace listing that it accelerates the financial close through automation. The activities it names are reconciliations, transaction matching and consolidation, along with others in the same group, which it calls record-to-report activities. According to the listing, automating them serves to reduce manual effort, resolve exceptions faster and improve financial accuracy.